**Worked Example: Two Requests to the Kepler Plugin for Claude**

The Claude marketplace listing for Kepler, a plugin for sourced financial analysis and model building, offers two sample prompts. One is a question and the other asks for a model, and the listing describes an additional output for the second kind.

**Request 1: a comparison question**

```
compare AAPL and MSFT gross margins over the last 4 quarters
```

This prompt names two companies by their ticker symbols, one metric and a time window of four quarters. According to the listing, Kepler responds with verified figures. Each number in the response is tied to the document it came from, the page in that document and the line item.

**Request 2: a model-building request**

```
build a 3-statement model for NVDA
```

Here the user names one company and asks for a financial model to be constructed. The listing's promise about figures applies to this request as well: they are verified, and every one is traced to its source document, page and line item. For model requests, Kepler also supplies downloadable Excel workbooks.

**What differs**

| | Margin comparison | Model request |
|---|---|---|
| Tickers in the sample prompt | AAPL, MSFT | NVDA |
| Figures traced to document, page and line item | Yes | Yes |
| Downloadable Excel workbooks | Not described for this kind of request | Yes |